Every Monday, a freelance ad manager named Tobias combs through reports to see which shopper searches led to sales and which targets merely used up money. He would like help with this routine targeting work.

According to its listing on the Claude marketplace, Adspirer Retail Media Ads takes on four such tasks. It handles keyword research and match types. It harvests converting search terms, meaning searches that produced conversions, from the search term report. It "prunes the negative keywords and ASINs draining budget." It also builds product and category targeting. Tobias asks for this work in conversation. The plugin, a retail media agent for Amazon Ads and Walmart Connect, requires his approval on every spend-affecting change, per the listing.